**Getting Eclipse JDT.LS on a Mac with Homebrew**

Mac users who need a Java language server for Claude Code can get Eclipse JDT.LS from Homebrew, where the package is called `jdtls`.

```bash
brew install jdtls
```

Running this command installs the server that provides code intelligence and refactoring for `.java` files. It is the macOS installation route documented for jdtls-lsp, a Claude Code plugin in Anthropic's `claude-plugins-official` GitHub repository.